**Q: Why would the corporate-legal ai-tool-handoff skill ask which matter I'm working on, when my in-house friend never sees that question?**

This skill, from Anthropic's claude-for-legal repository, tells Claude to check `## Matter workspaces` in the practice-level CLAUDE.md. If `Enabled` is `✗`, the default for in-house users, practice-level context is used and the matter machinery stays invisible.

If workspaces are enabled and no matter is active, Claude is told to ask which matter applies. You can say `practice-level` or run:

```
/corporate-legal:matter-workspace switch <slug>
```

The skill then has Claude load the active matter's `matter.md` for matter-specific context and overrides, and write outputs to `~/.claude/plugins/config/claude-for-legal/corporate-legal/matters/<matter-slug>/`. It says never to read another matter's files unless `Cross-matter context` is `on`.